The client-letter skill in Anthropic's legal-clinic plugin (claude-for-legal repository) writes routine letters to clinic clients and does not write anything to opposing counsel or a court. Its stated reason is short: "Different audience, different skill." For those recipients it points to two other commands, `/draft` and `/status court`.